A predicted stockout date can land two weeks late when nobody knows which day the stock was counted, and CSV exports almost never record that day. An out-of-date count is called the most common silent error by the inventory-planner skill in Anthropic's Small Business plugin. For that reason the skill has Claude ask the owner for the count's as-of date, which it treats as affecting the accuracy of everything downstream.